**Can one `tool_result` block settle both `wait` and the slow call?**

*Seems redundant to write two. The job is done either way.*

Each call gets its own block. With async tools on the Claude Messages API, `wait` and the slow tool are separate calls, and a `tool_result` block is matched to one of them by its `tool_use_id`. In the documented example, the wait call `toolu_02` receives only a short note, and the outcome goes to the `run_tests` call `toolu_01`:

```json
{ "type": "tool_result", "tool_use_id": "toolu_02", "content": "A result arrived." }
```

```json
{ "type": "tool_result", "tool_use_id": "toolu_01", "content": "227 passed, 1 failed: test_login" }
```

The `run_tests` call, first answered with `status: "running"`, stays running until that second block is in `messages`. The feature works on Claude Opus 4.8 and newer models.